**The `peer-video-state-change` event**

`peer-video-state-change` is the web Zoom Video SDK event that the Zoom plugin's Session Join Pattern labels "CRITICAL for rendering". Its payload has an `action` and a `userId`. When the action is `'Start'`, the handler attaches that user's video at `VideoQuality.Video_360P` and appends the returned element to the user's container in the DOM. For any other action it detaches the video. Here `stream` is the object from `client.getMediaStream()`.

```javascript
client.on('peer-video-state-change', async (payload) => {
  const { action, userId } = payload;
  if (action === 'Start') {
    const element = await stream.attachVideo(userId, VideoQuality.Video_360P);
    document.getElementById(`video-${userId}`)?.appendChild(element);
  } else {
    await stream.detachVideo(userId);
  }
});
```